In `marketing-monday`, the weekly growth briefing skill of Anthropic's Small Business plugin, the TikTok Ads connector supplies the paid layer. The data arrives through `growth-pulse`, the skill run in Step 1 to check whether growth is working, and consists of last week's spend, results, and cost per result shown beside the sales trend. These figures are reported as the platform's own claim next to the lead count from the CRM (customer relationship management system), and the two are never blended.